The general skill runbook of the Zoom plugin for Claude, part of Anthropic's knowledge-work-plugins repository, covers authorization problems in its "Fast Decision Tree". For scope or auth failures that occur during execution of a Zoom integration, the step it gives is to "pause and re-authorize with correct app type and scopes."